Suppose you want Claude Code's MCP servers and hooks restricted along with its Bash commands, and you don't want to use Docker. The built-in sandboxed Bash tool leaves those processes on the host, so you need a boundary around the entire Claude Code process, file tools included. A low-setup way to get it directly on the host operating system, with no container, is the sandbox runtime (`@anthropic-ai/sandbox-runtime`). It is in beta as a research preview, so its configuration format may still change.